Omar, a QA tester, is writing test cases for an MCP server that offers two ways for a connecting application to identify itself during OAuth sign-in. He needs to know which one a client picks when both are available.

The auth reference of the `build-mcp-server` skill in Anthropic's mcp-server-dev plugin gives the client priority order. Pre-registered credentials come first. Next is CIMD (Client ID Metadata Document, where an HTTPS URL serves as the `client_id`), if the authorization server advertises `client_id_metadata_document_supported`. Then comes DCR (Dynamic Client Registration), if the authorization server has a `registration_endpoint`. Prompting the user is the last step.

For Omar's server, a client with no pre-registration picks CIMD ahead of DCR when both are advertised. To test the DCR path, he uses a configuration that has a `registration_endpoint` and does not advertise CIMD support.